`tracing` and `log` are examples of logging libraries suited to a Model Context Protocol (MCP) server written in Rust. The best practice has two parts: pick a library that writes to stderr or to files, and configure the logging framework so that it avoids stdout. This matters for STDIO-based servers, where output on stdout corrupts the JSON-RPC messages and breaks the server.